**Claude answers, but downloads and clones in its session fail**

Rui is a backend developer on a Mac behind an inspecting proxy. In a local Code session of Claude Desktop on 3P (third-party inference), Claude replies normally because IT set `NODE_EXTRA_CA_CERTS`. Every `curl` or `git` command still fails certificate verification.

On macOS, those commands don't read `NODE_EXTRA_CA_CERTS`. They need a separate PEM file, named by both `CURL_CA_BUNDLE` and `GIT_SSL_CAINFO` in the `env` block of Claude Code managed settings. With an example file name:

```json
{
  "env": {
    "CURL_CA_BUNDLE": "/Library/Application Support/ClaudeCode/tools-ca.pem",
    "GIT_SSL_CAINFO": "/Library/Application Support/ClaudeCode/tools-ca.pem"
  },
  "parentSettingsBehavior": "merge"
}
```

The file holds the contents of `/etc/ssl/cert.pem` followed by the private CA certificates. New managed settings can replace Claude Desktop's policy, including the sandbox, so a device's first managed settings should include `parentSettingsBehavior`. Once IT deploys the change, Rui quits and reopens Claude Desktop.